**Decision Guide: Does Jotform Sign for Claude Fit the Document?**

Jotform Sign is a Claude marketplace plugin for creating, editing, and sharing e-signature documents without leaving Claude. Three questions help match a task against what its listing claims.

**Does the document need a signature?** The plugin is presented as a fit for documents that require signatures, with contracts, onboarding paperwork, and consent forms as the leading examples. It is aimed at people who would rather not start from scratch, and the listing says that contracts, agreements, forms, and approval documents take minutes to create.

**Is the document type among the named use cases?** The listing offers the plugin for "all use cases" and gives eight groups as examples. Sorted by who is likely to need them:

- For hiring and internal matters: employment contracts and onboarding documents; internal approvals, policies, and acknowledgments.
- For selling and serving clients: client agreements and service contracts; sales proposals and approval workflows.
- For dealing with other businesses: vendor and partnership agreements; NDAs (non-disclosure agreements) and confidentiality agreements.
- For property and participation: rental and lease agreements; consent and waiver forms.

**What do the signers need?** According to the listing, people can sign and complete documents from any device. It also says that the plugin sends documents out for e-signatures that are secure and legally binding.